**Q: If I already have a thesis on a name and want to update it, I assume thesis-tracker makes me go through the whole setup again: pillars, risks, target price and all that. Correct?**

No. The thesis-tracker skill in Anthropic's anthropics/financial-services repository treats the two cases separately in its first step, "Define or Load Thesis". The full list of fields (company, position, thesis statement, pillars, risks, catalysts, target price and stop-loss trigger) applies when creating a new thesis.

For an existing thesis, the instruction to Claude is: "If updating an existing thesis, ask the user for the new data point or development." You supply what changed, such as an earnings beat or a competitor move, and that development becomes an entry in the update log, which is the second step of the workflow.